**Q: In Claude Enterprise spend limits, an amount of zero means no cap, right? Plenty of systems work that way.**

It means the opposite here. In the Claude Enterprise Admin API, a spend limit's `amount` is nullable, and the two special values differ sharply. An `amount` of `null` means unlimited: no limit applies. An `amount` of `"0"` means usage credits are disabled for that member.

When you read limits, handle `null` as its own case and don't convert it to zero, because that would show an unlimited member as one with usage credits turned off. Non-null amounts are strings in minor units of the billing currency, which is why zero appears as `"0"`. The API is in public beta for organizations on Enterprise plans with usage credits enabled.